**Is there an official way to call Claude from a .NET app?**

*I'm building a backend service in C# and want to add Claude to it. Do I have to write my own HTTP wrapper, or does Anthropic ship something for .NET?*

You don't need your own wrapper. Anthropic provides the Anthropic C# SDK, a client library that gives applications written in C# convenient access to the Claude API. It is meant for .NET applications, and it includes integration with the `IChatClient` interface. If `IChatClient` matters for your project, that integration comes with the SDK. For direct use, the entry point is the SDK's `AnthropicClient` class, found in the `Anthropic` namespace.